Marta maintains a small internal support bot written in TypeScript. After she bumps her dependencies, the functions that opened conversations with Claude, all prefixed `unstable_v2_`, are no longer available from `@anthropic-ai/claude-agent-sdk`.

Her bot was built on the V2 session API of the TypeScript Agent SDK, an experimental interface that is no longer supported. TypeScript Agent SDK 0.3.142 removed these names:

- `unstable_v2_createSession`
- `unstable_v2_resumeSession`
- `unstable_v2_prompt`
- the `SDKSession` type
- the `SDKSessionOptions` type

Anthropic keeps the V2 documentation only as a reference for people who maintain code on Agent SDK 0.2.x or earlier. Marta's way forward on 0.3.142 is to rewrite those calls with the `query()` API and the session options it accepts.